When a webhook, notification or callback stops getting through, the receiving side's access log separates two different incidents: one where the sender's calls leave no entries, and one where they appear with errors. The log should therefore be read before anyone speculates about the sender. A 403 rejection tied to an identity nobody expected is named as the finding that turns up most often. This guidance for "A stopped talking to B" symptoms is the third first check in the deploy-rollout reference, a fictional worked example shipped with the On-Call Kit (anthropics/oncall-kit).